**Reading a month of Claude Haiku 5.5 usage, line by line**

A logistics company tallies its Claude Haiku 5.5 traffic at month's end. Every rate for this model comes in two versions, and prompt length decides which one applies: one price for prompts up to 100,000 tokens, a higher one above that. MTok means one million tokens.

| Line item | Prompt size | Tokens | Rate / MTok | Cost |
| :-- | :-- | :-- | :-- | :-- |
| Input | up to 100,000 | 400M | $0.10 | $40 |
| Input | over 100,000 | 20M | $0.50 | $10 |
| Output | up to 100,000 | 30M | $0.50 | $15 |
| Output | over 100,000 | 2M | $2.50 | $5 |
| 5-minute cache writes | up to 100,000 | 8M | $0.125 | $1 |
| 1-hour cache writes | up to 100,000 | 5M | $0.20 | $1 |
| Cache reads | up to 100,000 | 300M | $0.01 | $3 |

The total is $75. Notice the fourth row: those output tokens cost five times more because the *prompt* was long, regardless of how short the replies were.

Had the cached traffic come from prompts over 100,000 tokens, 5-minute writes would have cost $0.625 / MTok, 1-hour writes $1 / MTok, and reads $0.05 / MTok.

In both tiers, a Claude Haiku 5.5 cache read is 10% of the base input price. Do not carry that ratio over to another model's tally. Claude Opus 5.6, Claude Opus 5.5, Claude Sonnet 5.6, and Claude Sonnet 5.5 charge 5%, and Claude Fable 5.2, Claude Mythos 5.2, Claude Fable 5.1, and Claude Mythos 5.1 charge 2.5%.